# Decision guide: does Airfield Directory suit your flight planning?

Airfield Directory is a Claude marketplace plugin offering airfield reports, fees and aviation data. The questions below match common planning needs to what its listing says it does.

**Are you a general aviation pilot?** GA pilots are the audience the listing names, and it presents the plugin as an "AI co-pilot for flight planning."

**Is cost or sign-up a concern?** According to the listing, the plugin is free and public, and no account is needed.

**Are you choosing stops along a multi-region route?** The plugin supports route planning across regions and can filter airfields in four ways. Match the filter to the constraint:

- If the flight is under instrument flight rules, filter by IFR capability.
- If the aircraft needs a particular fuel, filter by fuel type.
- If the aircraft needs a certain amount of runway, filter by runway length.
- If other pilots' opinions matter, filter by community ratings.

**Do several airfields pass the filters?** Price can separate them, because the plugin compares fuel prices and landing fees using data from Aerops. Community pilot reports offer a second way to decide, with insider tips covering facilities, transport and local quirks.

**Is the destination abroad?** The listing claims worldwide search across 40,000+ airfields, by name, city or ICAO code (the international airfield identifier), along with geo searches.